"Give me everyone who visited the pricing page this week," a growth-focused seller types, and then adds a vaguer request about "engaged contacts". The contact-actions skill in the Common Room plugin for Claude translates such phrases into contact filters. The pricing request becomes contact web visits to /pricing in the last 7 days. "High intent" maps to lead score percentile, intent topics, or the workspace's intent score. "Attended the webinar" maps to activity type and date, or to the segment the list was saved to. "At ICP accounts" uses organization filters for the ideal customer profile taken from the company context, meaning what the company sells and to whom. The second request is different because "engaged contacts" is ambiguous. For that kind of signal, the skill tells Claude to propose a concrete filter and confirm it with the seller.